Most developers at an insurance software firm show up on the dashboards with the company-wide environment label, but the data science group's terminal sessions carry different labels entirely. Helene, who administers the Claude apps gateway, suspects a bug.

The cause is in her own `gateway.yaml`. The fixed labels come from `telemetry.resource_attributes`, yet months ago a colleague set `OTEL_RESOURCE_ATTRIBUTES` in the `env` block of the data science group's managed policy, the gateway's per-group settings. When a policy sets that variable, Claude Code terminal sessions matched by the policy receive the policy's value instead of the gateway-wide labels. It is a replacement, so those sessions don't get both.

Helene can remove the variable from the policy so the group receives the shared labels, or keep it when that group should be labelled differently from everyone else.